**Sending custom HTTP headers to an MCP server from the Inspector**

If an HTTP or SSE server expects particular headers, the MCP (Model Context Protocol) Inspector can set them from the command line as quoted name and value pairs. Use `--header "Name: Value"` and repeat it for additional headers. One restriction applies to the web client: the server must be an ad-hoc HTTP/SSE target, such as one given by `--server-url`, and not an entry from a `--catalog` or `--config` file.